`grep "= 0"` lists the pure virtual methods in the Zoom Windows Meeting SDK headers, since those declarations end with `= 0` and a listener class must implement each one of its interface. The Zoom plugin's implementation guide shows one command for all headers in `SDK/x64/h/` and two that each target a single interface file:

```bash
grep "= 0" SDK/x64/h/*.h
grep "= 0" SDK/x64/h/auth_service_interface.h
grep "= 0" SDK/x64/h/meeting_service_interface.h
```